**My slash command's header hook approves some tool calls and blocks others. For Auto mode in Claude Desktop, do I relocate the whole thing to the plugin's `hooks` directory?**

Split it and move only the part that approves. With Claude Desktop 19.9903.1 or later in Auto mode, a hook under the frontmatter `hooks` key of a skill, slash command, or sub-agent can't approve a tool call, but it can still deny or ask, so that part keeps working where it is.

Moving everything carries a risk: some SSH remote sessions run a plugin without its `hooks` directory, for example when the device gets its configuration from the Enterprise Admin Console. Deny or ask logic placed there would be missing in those sessions.